Adding a new line at a known position is a different edit from exchanging one existing string for another, and Claude has a separate command for each. Having examined a file or directory through the Claude API, a supported model such as claude-sonnet-4-6 might request either kind of change. Placement by line number is the job of `insert`, and swapping old text for new text is the job of `str_replace`. Both commands belong to the text editor tool.